The MIT License is the license of the Claude Cookbooks project, and it extends to contributed work. CONTRIBUTING.md in the anthropics/claude-cookbooks repository puts it this way: "By contributing, you agree that your contributions will be licensed under the same license as the project (MIT License)." The act of contributing is what constitutes the agreement.